**How a policy gap becomes a tracked item in claude-for-legal**

A gap between a new regulation and an existing policy gets an owner and a deadline once it moves from analysis to tracking. In Anthropic's claude-for-legal repository, the gap-surfacer skill receives those gaps. Two ratings trigger the conversion into a tracked item: Partial (the policy covers one piece of the requirement and misses another) and Full (the policy contradicts the requirement or is silent on it). These findings come from policy-diff, the regulatory-legal plugin skill run with `/regulatory-legal:policy-diff`, whose handoff instruction reads: "every Partial or Full gap becomes a tracked item with owner and deadline."